Tomasz, a developer who volunteered to produce his team's first productivity report, has copied a reporting prompt onto his laptop. It tells Claude Code to look at sprint velocity and completed tickets, and he wonders what has to be set up before Claude Code can reach the team's ticket data.

The prompt he copied is the Claude Code ROI report generation prompt from `report-generation-prompt.md` in the GitHub repository anthropics/claude-code-monitoring-guide. It lists one prerequisite: the Linear MCP server must be configured first. That server is the connection between Claude Code and Linear, and the prompt depends on it because it begins "Using the Linear MCP" and asks for issue completion metrics from actual Linear data.

The guide gives this command to add it:

```bash
claude mcp add linear -s user -- npx -y mcp-remote https://mcp.linear.app/sse
```

With the server in place, Tomasz can run the report command.